An operations head at a diversified investment firm supports three groups: analysts who cover public companies, a team that evaluates acquisitions, and advisors who look after client portfolios. She needs to match each group with the right Claude setup.

Three pre-built Cowork plugins announced by Anthropic on February 24, 2026 line up with them. Plugins turn Claude into specialized agents for a role or department.

- **Equity research** streamlines workflows like parsing earnings transcripts, updating financial models with new guidance, and drafting research notes.
- **Private equity** supports deal sourcing and diligence by reviewing large document sets, extracting standardized financial data, modeling scenarios, and scoring opportunities against investment criteria.
- **Wealth management** helps advisors analyze portfolios, identify drift and tax exposure, and generate rebalancing recommendations at scale.